**The `mcp-tunnel/` deployment directory**

`mcp-tunnel/` is the working directory for the programmatic-access Docker Compose deployment of MCP tunnels on Claude Platform (research preview). It holds two subdirectories, `config/` and `data/`. The tunnel containers run as the non-root UID `65532` and need write access to `data/`, so ownership of that folder is handed to the same UID when the directory is prepared:

```bash
mkdir -p mcp-tunnel/{config,data}
cd mcp-tunnel
sudo chown 65532:65532 data
```